**From command-style workflows to `SKILL.md` files**

Choosing an auth model, scopes and redirect flow for a Zoom app is handled by the `/setup-zoom-oauth` workflow, and building bots, recorders and real-time meeting processors is handled by `/build-zoom-bot`. Both are skills, each with a file of its own:

```
skills/setup-zoom-oauth/SKILL.md
skills/build-zoom-bot/SKILL.md
```

They belong to the partner-built Zoom plugin in anthropics/knowledge-work-plugins on GitHub. That Claude plugin's changelog, under "Unreleased", says it "converted command-style workflows into `SKILL.md`-based workflows under `skills/`".